The message ID is what to pair with your own customer ID in your logs when one user profile covers your whole application for Enterprise Frontier Safeguards (EFS) on Claude Platform. The reason is a limit of the shared profile: it doesn't tell your customers apart. For each message, record the ID that you use for the customer together with the message ID.